**Does the new persona still work on code?**

That question settles one choice when writing a Claude Code output style, the markdown file that changes Claude's role, tone, and output format. A reviewer persona still handles code, so Claude Code's guidance on security and code quality remains useful to it. A persona that swaps the role out completely should go without the coding instructions, which is what a custom style does by default. For the first kind, write `keep-coding-instructions: true` in the frontmatter, bearing in mind that sessions using the shorter system prompt are unaffected by it.